**The Claude Science setup wizard**

The setup wizard in the Claude Science desktop app appears after sign-in and covers three choices: enabling connectors and skills, setting which websites Claude can access, and deciding whether memory is on. None of these choices is permanent, since each can be changed in Settings at any time. The desktop app has closed, with access ending December 16, 2026 (January 8, 2027 for Enterprise), and Claude Science is now in Claude.